**Q: Can I pull our Claude API spending from a script, using my normal API key?**

You can script it, but you need an Admin API key, which you get from the Claude Console and which starts with `sk-ant-admin`. Spending comes from the Cost API, one of the two main endpoints of the Usage & Cost Admin API. Send a GET request to `https://api.anthropic.com/v1/organizations/cost_report` with `starting_at` and `ending_at` timestamps in the format `%Y-%m-%dT%H:%M:%SZ`. Keep the key in an environment variable and never commit it to version control. In Python:

```python
import os
from datetime import datetime, time, timedelta
import requests

end_time = datetime.combine(datetime.utcnow(), time.min)
start_time = end_time - timedelta(days=7)
response = requests.get(
    "https://api.anthropic.com/v1/organizations/cost_report",
    headers={
        "anthropic-version": "2023-06-01",
        "x-api-key": os.getenv("ANTHROPIC_ADMIN_API_KEY"),
        "Content-Type": "application/json",
    },
    params={
        "starting_at": start_time.strftime("%Y-%m-%dT%H:%M:%SZ"),
        "ending_at": end_time.strftime("%Y-%m-%dT%H:%M:%SZ"),
    },
    timeout=30,
)
```